**Isn't the issuer just `https://sts.amazonaws.com/`?**

*I spotted that string inside an STS token and was about to use it as `issuer_url` for my Claude federation issuer.*

That string is the name of a claim in the token, which carries fields such as `aws_account`. For Workload Identity Federation with the Claude API, `issuer_url` is your AWS account's own STS issuer URL, of the form `https://<uuid>.tokens.sts.global.api.aws`. It is unique to that account. The URL exposes a public JWKS endpoint (the keys for verifying token signatures), so set `jwks` to discovery mode:

```json
{
  "name": "aws-sts",
  "issuer_url": "https://<uuid>.tokens.sts.global.api.aws",
  "jwks": { "type": "discovery" }
}
```

Copy your real value from **Get Token Issuer URL** on **IAM > Account settings** after enabling outbound web identity federation.